**Works in testing, breaks in Claude Desktop**

A widget-bearing MCP server that fails in Claude Desktop after working in MCP Inspector probably has a tool result that is too large. Desktop limits tool-result text and Inspector imposes no such limit, so an oversized payload goes unnoticed in the latter. This diagnosis is one row of the symptom-to-cause table in `payload-budgeting.md`, which belongs to the `build-mcp-app` skill of the mcp-server-dev plugin in the anthropics/claude-plugins-official GitHub repository.